**Q: One of our customers churned. Can I update the profile on their old EFS workspace and hand it to a new client?**

No. On Claude Platform, the `user_profile_id` field in the Admin API create-workspace request is what links an Enterprise Frontier Safeguards (EFS) workspace to a customer, and that link can't be changed or removed. Never reuse the workspace and its user profile for somebody else. If you do, the new client's safety data goes to the first customer's bucket and key.

The new client needs a separate workspace, created with their own user profile ID. The field is spelled `userProfileId` in the Java SDK, `userProfileID` in PHP, and `UserProfileID` in C# and Go.